The `fto-triage` skill in the ip-legal plugin of Anthropic's claude-for-legal repository tells Claude to flag willfulness risk in every freedom-to-operate triage, whatever else it finds. Its reasoning is that once the triage surfaces a specific patent, the company has knowledge of that patent. Going ahead without further counsel review can then support a willfulness finding and enhanced damages under § 284. The skill says patent counsel should document the path forward.